**Four assumptions about Claude `search_result` blocks that turn out to be wrong**

The `search_result` content block lets Claude, through the Messages API, cite content that an application supplies with a source and title. These misreadings of its rules apply equally to `claude-opus-5-6` and the other Claude models.

**"Retrieved content can be replayed in the assistant's turn."** It cannot. The API rejects an assistant message containing search results. They belong in a user message, either directly in its content or inside a `tool_result`, the block that carries a tool's output back to Claude.

**"Whatever can accompany a search result in one place can accompany it anywhere."** The answer depends on the container. In a user message, text, image, document and any other content blocks may sit next to search results. A `tool_result` content array is stricter: as soon as one entry is a `search_result`, every entry has to be one, and anything else triggers a validation error.

**"A result can embed the screenshot from the page it came from."** Search results support text content exclusively, without images or other media. The screenshot can travel as a separate image block beside the search results at the top level of a user message.

**"Citations appear because the block has a source and title."** Citations are disabled until requested with this field on the block:

```json
"citations": { "enabled": true }
```

Adding it to only the important results does not work either. The setting is all-or-nothing across a request, and differing values among search results produce an error.